**My understanding is that Claude for Healthcare isn't cleared for clinical use yet. Correct?**

Correct. The README of the Claude for Healthcare plugin, in Anthropic's anthropics/healthcare repository, marks it experimental. Everything in the plugin is under active development and provided as-is for evaluation against test or sandbox systems. The README states that it "is not validated for clinical use, not a medical device, and should not drive patient-care or coverage decisions without qualified human review." That limit reaches both sides of the work: a provider's decisions about care and a payer's decisions about coverage each need a qualified person to review them.